A developer at a clinic network runs a quarterly export of staff conversations with Claude. Word and Excel add-in sessions never appear, and Cowork content from two months ago is missing. The company's Claude Enterprise organization has HIPAA readiness enabled.

Both symptoms follow from that setting. In organizations with HIPAA readiness enabled, the Compliance API local session endpoints (`/v1/compliance/apps/sessions/local`), which serve sessions on users' machines, return Cowork and Claude Code sessions only. Local sessions from other products, such as Claude for Microsoft 365, Claude Science or Claude in Chrome, are not returned. Captured session content in these organizations is stored for 30 days.

A quarterly schedule outlasts that storage period. The developer should run the export at intervals shorter than 30 days and expect `cowork` and `claude_code` as the `product_surface` values from the local endpoints.